Everyone who opens a Claude artifact sees the figures it contains, and saved figures are no exception. An artifact is also able to read the linked accounts of whoever opens it. That reading happens only if the viewer allows Plaid, the service connecting apps to banks, and has Personal Finance, the account-linking beta for US users on Pro, Max, and Ultra plans.